Members of a birdwatching app upload a photo, and a slow range-map lookup runs while they keep talking to Claude. The developer had already stripped every sentence from the front of the message that returns the lookup, yet requests still failed whenever a new photo led that message.

The lookup is an async tool call on the Claude Messages API: it got a `tool_result` with `status: "running"` first, and the finished output follows as a late result. The error `` `tool_result` blocks must come before other content `` treats text blocks and image blocks alike. Either kind placed ahead of a late result triggers this 400 `invalid_request_error`, so removing only the text left the photo as the cause.

The fix is to move the message's `tool_result` blocks to the front and let both the photo and any caption follow them.